AI Fluency for Scientists (beta), offered on Claude Academy, is divided into six sections, in this order:

1. Lay the groundwork
2. Give AI the context and goals it needs
3. Build good habits for working with AI
4. Learn to work agentically
5. Find the edge of Claude's evolving capabilities
6. Set benchmarks for the progress that matters to you